Tokens that a self-hosted Claude Managed Agents server signed with its previous agent identity key may not have expired yet when a new key takes over, so the previous key remains published until they do. The incoming key has the opposite constraint: all MCP servers and gateways that check tokens need it before any of your servers start signing with it. These rules apply to a planned change, not a leak. For keeping the earlier key published, see `published_key_files`.